# What server-side fallback is and what it accepts

Server-side fallback has the Claude API retry a refused request on another model and return one response. The feature is in beta on the Claude API and on Claude Models on Google Cloud (Anthropic managed). A request opts in with the `fallbacks` field and the beta header `server-side-fallback-2026-07-01`.

Ten models support it: `claude-fable-5-2`, `claude-mythos-5-2`, `claude-fable-5-1`, `claude-mythos-5-1`, `claude-fable-5`, `claude-opus-5-6`, `claude-opus-5-5`, `claude-opus-5`, `claude-sonnet-5-6` and `claude-sonnet-5-5`.

## The trigger

A refusal from a safety classifier is the one event that starts a fallback. A rate limit error or an overload error comes back to the caller, and the application has to retry it in the usual way.

## The two forms of the field

The value is either the string `"default"` or a list of entries. The string form looks like this:

```json
{ "fallbacks": "default" }
```

The list form names the models, shown here with placeholders:

```json
{
  "fallbacks": [
    { "model": "<first permitted fallback model>" },
    { "model": "<second permitted fallback model>" }
  ]
}
```

Any string other than `"default"` produces the 400 error `fallbacks: Input should be a valid array`. So does `"default"` itself when it is sent with the older `server-side-fallback-2026-06-01` beta.

## Limits on the list

The list holds three entries at most, and each entry has to resolve to a different model. An entry can carry five fields: `model`, `max_tokens`, `output_config`, `speed` and `thinking`. A field that only the request can set is rejected on an entry with a 400 `invalid_request_error`, and removing it from the entry fixes the error.